`srt proxy` is a mode of the Anthropic Sandbox Runtime (srt), Anthropic's tool for enforcing filesystem and network restrictions on processes. It runs only srt's HTTP proxy and starts no sandboxed child process, which suits a host that runs its workload somewhere else. The same mode is available as a single-file executable named `srt-proxy`, built with this command:

```bash
bun run build:srt-proxy
```

The command line, the decider protocol and the security model are described in `docs/srt-proxy.md` in the `anthropics/sandbox-runtime` repository.